Google Analytics, Mailchimp and Semrush each appear in more than one connector category of Anthropic's marketing plugin, and one category lists all three together as other options. The included MCP server in that category is Supermetrics. In the plugin, part of the repository anthropics/knowledge-work-plugins, this category is called Marketing analytics, and its files refer to the connected tool as `~~marketing analytics`.